A `PostToolUse` hook on Bash may fire early and see no output in a Code session when the user writes during a running command. Third-party (3P) deployments of Claude Desktop got this behavior with v20.24353.0 on 2027-01-05. Administrators who accept that subagents and commands stay in the foreground can stop it through Claude Code's managed settings. Anyone without managed settings so far should use the guide "Add a key to Claude Code managed settings", as a first key can disable other policies. The key is `CLAUDE_CODE_DISABLE_BACKGROUND_TASKS`, and its value is `1`.